**What `expected` means in a Claude app eval**

`expected` is a per-case field that sits next to the input in most, though not all, cases of an eval for a Claude-powered application. An eval here means a set of input examples, a way to run the app on each one, and a way to grade each output. The name suggests a ground-truth answer, but the field does not always hold one. Its contents depend on the grading method, so the grader is decided first and the field's shape follows from that decision.